**The `data` array in a `/v1/embeddings` response**

`data` is the array of results in the JSON object that the Atlas Embedding and Reranking API returns from `/v1/embeddings` for Voyage AI models. Every item has `"object": "embedding"`, an `embedding` array of floats and an `index`. Beside it sit `"object": "list"`, the `model` name and `usage.total_tokens`, which reports token usage.

```json
{
  "object": "list",
  "data": [
    {
      "object": "embedding",
      "embedding": [-0.013131560757756233, 0.019828535616397858 /* ... */],
      "index": 0
    },
    {
      "object": "embedding",
      "embedding": [-0.0069352793507277966, 0.020878976210951805 /* ... */],
      "index": 1
    }
  ],
  "model": "voyage-4",
  "usage": {
    "total_tokens": 10
  }
}
```